The founder of a five-person design studio pays for Claude on an individual plan and would like the whole studio to ask Claude for help in their shared Slack channels. A friend at a larger company, which reaches Claude through a third-party deployment, wants the same thing.

The product they are both after is Claude Tag: Claude working in a team's Slack channels, where people tag it like a colleague. Neither of them qualifies yet. Claude Tag requires a Team or Enterprise plan, and individual plans and third-party deployments are excluded. The founder's first step is to get the studio onto a Team or Enterprise plan, before installing the Slack app or generating a pairing code. The friend's company needs one of those two plans as well.